A trade journalist writing about software contractors has a question for her article. How does a firm that relies on AI handle a client's whole body of code when the client is a large company in a sensitive industry?

Anthropic's case study on Headstart, an AI-native software development company, describes one answer. Headstart has enterprise clients in industries like healthcare and financial services, and for them data privacy is paramount. The Headstart team uses Claude's projects feature to work with entire codebases while maintaining the security that those clients require. A codebase is the full set of source code for a piece of software. The case study says that this combination of powerful features and trust has made Claude indispensable to Headstart's workflow, a statement that the journalist should attribute to the case study.